A data scientist has been handed the job of connecting her team's pipeline to Claude using its existing cloud identity instead of a key. She has never configured anything like this and is concerned that she will get a setting wrong and only find out when the pipeline fails.

The Claude Console has a guided setup flow for configuring workload identities under Workload Identity Federation (WIF), the Claude Platform feature that swaps static API keys for short-lived credentials issued at request time. The flow validates each step as she goes. It finishes with a test command that confirms the workload can authenticate, so she has a direct check before relying on the setup. Anthropic describes setting up a first workload this way as a matter of minutes.